**Q: Who marks a Claude Tag thread in Slack as finished, me or Claude?**

That depends on the end condition you write into the task. Three kinds of condition can close a Claude Tag thread:

- **An objective check passes.** Claude closes the thread on its own. Example: "Done when CI is green."
- **You approve a prepared result.** You close it with one click. Example: "Draft the status memo and post it here for approval."
- **You choose between options.** You close it with one word. Example: "Research approaches A and B and recommend one."

For the first kind, Claude has to be able to observe the check, so the CI example works only when Claude has access to CI. If no verifiable condition exists, nobody can close the thread.